`join_retry_attempts` and `join_retry_interval_ms` set how many times, and how far apart, a Zoom Meeting SDK bot on Linux tries to enter a meeting. The Zoom plugin's Linux bot guide advises raising `join_retry_attempts` for high-priority meetings or when the owner (the user the bot joins on behalf of) is often late, and lowering it for testing or short-lived meetings. It advises a longer `join_retry_interval_ms` for meetings with a long pre-join buffer and a shorter one when failures need to be detected faster.